**Tool calls with no note in front of them**

An agent interface on the Claude API should expect either zero or one short note ahead of each tool call from a supported model such as `claude-fable-5-1`. The ceiling is 1 per call, and the model is free to leave any note out. Interleaved thinking isn't a requirement for these notes, nor does it exclude them, since one response may contain both. The notes, delivered as `thinking` blocks in beta, are progress updates.